**Requirements check: an internal data-cleanup assistant**

An operations team wrote five requirements for an assistant that tidies exported data. Each one is matched here to a part of Claude Managed Agents (beta) or to a sample app in the `anthropics/claude-quickstarts` GitHub repository. A session is a running agent instance, and events are the messages exchanged between it and the application.

**R1. Users see a list of their conversations.** All three chat quickstarts tie conversations to sessions. The assistant-ui app treats sessions as the thread list, which fits this requirement most directly. For comparison, the Chat SDK app keeps one persistent session for each conversation, and the CopilotKit app relies on the AG-UI adapter to map a chat thread to a managed session.

**R2. The chat shows what the agent said and which tools it used.** The assistant-ui quickstart, whose chat is composed of assistant-ui primitives, passes the session event log through a single reducer that produces messages and tool cards.

**R3. Shell commands wait for a person's decision.** In that same quickstart, a spreadsheet analyst, an inline Allow/Deny gate appears for every bash command before it runs.

**R4. A user can redirect the agent partway through a job.** The session event stream is the feature for handling events and steering an agent while it runs.

**R5. The cleanup also happens every Monday morning.** Scheduled deployments run an agent on a recurring cron schedule.

R1 through R3 all point to `managed-agents/assistant-ui` as the starting code. R4 and R5 are platform features and need to be planned separately from the choice of chat framework.